A graduate student named Tomás has two kinds of files on his laptop. A collaborator sent single-cell RNA-seq results ending in .h5ad, and the sequencing facility delivered others ending in .h5. He wants help checking their quality and wonders whether he must first convert one set to match the other.

For Claude's single-cell-rna-qc skill, no such conversion is needed between these two, because the skill works with single-cell RNA-seq data in both .h5ad and .h5 files. With the skill added, Claude can run quality control on either type, using scverse best practices, MAD-based filtering and comprehensive visualizations.

Tomás gets the skill as a ZIP download. He can upload it in Claude.ai by opening skills, selecting Add and choosing the upload option, or he can unzip it into a folder named single-cell-rna-qc inside `~/.claude/skills/` for Claude Code.